**Migrating from a hosted scraper that filtered bad sites. Does Claude's browser tooling do the same?**

No filtering happens by default. With the browser toolset in Anthropic's Python and TypeScript SDKs (in beta), the Claude API leaves the URLs Claude opens unfiltered, and the SDK checks none of them until you give it a URL policy. That policy is a function you write and pass as `url_policy` in Python or `urlPolicy` in TypeScript.

Aim for one that refuses each `navigate` URL your task has no use for. Keep its reach in mind, though: it inspects only the URL in a `navigate` call and isn't a network control. Clicked links, redirects and a page's own requests need request interception in your driver and egress rules on the container.